"Responsible Use of Anthropic's Models: Guidelines for Organizations Serving Minors" is one of four articles on protecting minors that Anthropic publishes in the Safeguards collection of the Claude Help Center. The other three are "Child safety guidance for developers", "CSAM Detection and Reporting" and "Age assurance on Claude". The first title addresses organizations that serve minors, while the child safety guidance addresses developers.